Every page of an engineering handbook follows the same Markdown template, enforced by the technical writer who maintains it. She wants the handbook's Claude API assistant to receive whole topics in its prompts, never half of one topic joined to half of another.

Structure-based chunking suits her RAG (Retrieval Augmented Generation) pipeline. It divides text along the document's natural structure, meaning headers, paragraphs and sections. It gives the cleanest, most meaningful chunks because each one represents a complete section. She would split each handbook page at its headers and treat every section as one chunk.

The approach only works when the document structure is guaranteed, as with her well-formatted Markdown files. Many real-world documents are plain text or PDFs without clear structural markers. If vendors later send her such files, she will need another method for them, such as size-based chunking, which works with any document type.